One line per event, showing its type and ID, is enough for a quick look at what has happened in a Claude Managed Agents session. Getting that output from PHP needs no open SSE connection. The Claude PHP SDK can list the session's events on request, and a plain `foreach` visits each one:

```php
$events = $client->beta->sessions->events->list($session->id);
foreach ($events->pagingEachItem() as $event) {
    echo "{$event->type}: {$event->id}\n";
}
```

This approach is called polling, and it rests on `events->list()` together with `pagingEachItem()`.